**The non-deferred tool condition on cache hits for inline definitions**

A non-deferred tool, meaning a `tools` entry without `defer_loading: true`, is the precondition for adding tools by value without a cache miss in the Claude Messages API. With at least one present, a definition appended in a `role: "system"` message leaves the opening of the rendered prompt unchanged. The prompt cache hits, and the appended message is the only new input processed. A tool search tool meets the condition. By-value definitions are a beta feature that needs the `inline-tools-2026-09-15` header.